**Q: Is there a way to make Claude always answer in a JSON shape I define? I'm new to the Claude API and my parser keeps choking.**

Yes, the feature is called structured outputs. You describe the shape you want as a JSON schema, include that schema with your request to Claude Platform, and Claude's response follows it. For example, a schema that declares `name` and `email` as strings and `demo_requested` as a boolean, with all three required, gets back a JSON object with those fields and types. The schema travels with the request itself, inside the `output_config.format` field of a Messages API call, so each request states the shape of the answer that it expects.